Every night, a deployment job for a ferry-timetable assistant copies a small file of settings onto fresh virtual machines. One line in it is the credential that lets the machines fetch jobs for the agent. Last week a contractor attached that file to a bug ticket.

The credential is `ANTHROPIC_ENVIRONMENT_KEY`, the environment service key that a self-hosted Claude Managed Agents (beta) worker on the Claude API uses to poll its work queue and submit results. It belongs in a secrets manager. Environment files and sandbox images are both the wrong place for it.

The ticket counts as suspected exposure, so the developer should act immediately: revoke the key and generate a replacement. Rotation is the developer's job, since Anthropic can detect anomalous usage patterns but cannot know that a key leaked. Revocation is validated on every request and takes effect on the worker's next call.